# True or false: prompt cache lifetimes on the Claude API

Claude's prompt caching keeps a prompt prefix for a set lifetime (TTL): 5 minutes by default, or 1 hour at additional cost when `cache_control` includes `"ttl": "1h"`. Here are five claims to test.

**"The 1-hour cache responds faster."** False. Both durations behave the same with respect to latency. Improved time-to-first-token is generally seen for long documents.

**"A system prompt sent every minute should move to the 1-hour cache."** False. A prompt used regularly, more often than every 5 minutes, belongs on the 5-minute cache, which keeps refreshing without any additional charge.

**"Setting `"ttl": "1h"` turns an existing 5-minute entry into a 1-hour entry on the next read."** False. Reading an entry that was cached with a 5-minute TTL restarts its 5-minute lifetime, whatever `ttl` the reading request now sets.

**"If a 1-hour breakpoint misses, the request always pays for a 1-hour write."** False. Requests that mix TTLs are billed from three token positions: `A` (last cache hit), `B` (last 1-hour `cache_control` block after `A`, or `A` if none exists) and `C` (last `cache_control` block). When a 1-hour breakpoint misses but the final 5-minute breakpoint after it hits, the three positions coincide and the entire cached prefix is billed as a cache read.

**"A breakpoint beyond the last hit is always a miss."** True. Whenever `B` or `C` is larger than `A`, it is necessarily a cache miss. In the extreme case where all breakpoints miss, `A` is zero and no cache read is billed.